Telling a user why Claude's streamed reply was stopped is sometimes possible from API data and sometimes not. When a safety classifier refuses a Messages API stream, the response may include a category and an explanation, but either value can be `null`, which is why a default notice written by the developer is needed. Both values are in `stop_details`, under the names `category` and `explanation`, next to `type: "refusal"`. That object and `stop_reason: "refusal"` arrive within the `delta` of the `message_delta` event.